`github.com/anthropics/anthropic-sdk-go/v2` is the package imported by Anthropic's sample manual tool loop for Claude in Go. The loop makes its requests through the non-beta `client.Messages.New`, with the model `claude-opus-5-6` and a `MaxTokens` of 16000. Every request includes the entire history accumulated so far and the same tool list.

```go
import "github.com/anthropics/anthropic-sdk-go/v2"

resp, err := client.Messages.New(context.Background(), anthropic.MessageNewParams{
    Model:     "claude-opus-5-6",
    MaxTokens: 16000,
    Messages:  messages,
    Tools:     tools,
})
```